**The 5 to 16 minute delay after a closed lid**

About 5 to 16 minutes pass, with the SSH server's default settings, before a host realizes that a device running a Claude Desktop SSH remote session has had its lid closed or has lost its network. Only once the host sees that no Claude Desktop is connected to the remote server does the clock start on the unattended time limit, which ends Claude Code engines and is set on Linux hosts through `unattendedLimitMinutes` (Claude Desktop 6.6395.0 or later on each device).